Reviewing a colleague's pull request, Samir sees a call that retires a container of agent notes. The version and beta header values are left as blanks marked "fill in later", and he wants to suggest concrete ones.

The call targets the Claude API's beta endpoint for archiving a memory store (a named container for agent memories), `POST /v1/memory_stores/{memory_store_id}/archive`. Example requests for this endpoint send the same two headers together:

```
anthropic-version: 2026-10-21
anthropic-beta: agent-memory-2026-07-22
```

The pair appears in the requests for `api.anthropic.com`, for Claude Platform on AWS, and for Google Cloud (Anthropic managed), so Samir can propose these values for any of those three. The beta value is `agent-memory-2026-07-22` and the version is `2026-10-21`. He adds a review comment that the operation is permanent.